"Why keep sending a note that Claude no longer reads?" asks a developer tidying a travel-expense bot. His cleanup routine deletes used one-turn reminders, and requests on the Claude API began returning 400 errors.

His reminders are turn-scoped system messages, sent with the beta header `mid-conversation-system-clear-at-2026-08-21`:

```json
{
  "role": "system",
  "clear_at": "next_user_message",
  "content": "Convert amounts to euros in this reply."
}
```

The API does the clearing itself. At the next user message, including one that holds only `tool_result` blocks, Claude stops reading the reminder. The history has to stay intact, though. On models with preserved thinking, removing or rewording a reminder makes the thinking after it invalid, so the request fails the prefix check.

The fix is to drop the cleanup routine and keep every reminder in `messages`, cleared or not. The exception is a reminder holding something that must be removed, such as a secret.